A calendar reminder on a solo developer's phone reads "raise subscription fees before September 1." She set it because her gardening-journal app runs on Claude Sonnet 5, and she had noted that the model's launch price was introductory and due to go up.

The reminder can be deleted. On August 10, 2026, Anthropic announced that the introductory pricing for Claude Sonnet 5, $2 / $10 USD per MTok (million tokens), had become the standard price. The increase to $3 / $15 USD per MTok, previously scheduled for September 1, 2026, was cancelled. Her forecasts for Claude Sonnet 5 should therefore use $2 / $10 where she had penciled in $3 / $15.